The Claude Team plan includes Claude Cowork and the Slack plugin in both its standard and premium seats. Cowork is where Claude completes multi-step tasks in the files and tools a user chooses. Anthropic lists Team at $20 per seat per month for teams of 2 to 150. The plan also includes self-serve seat management and extra usage at API rates. Usage limits apply, the listed price does not include applicable tax, and prices and plans are subject to change at Anthropic's discretion.